The Admin API member sign-out (`POST /v1/organizations/users/{user_id}/sign_out`, in beta for Claude Enterprise organizations) has effects beyond the organization that sends it. Only the OAuth tokens it ends are limited to that organization. Sessions, trusted devices (those registered for sensitive actions), and push-notification registrations belong to the person's Claude account, so ending them also affects the person's other organizations and any individual plan.